**When programmatic tool calling helps latency**

Programmatic tool calling, the Claude API feature where the model writes a script that makes tool calls from a code execution container, helps most when a job ends in a sum, a filter, or a count, since code does those better than the model. It carries a fixed overhead for starting the container and writing the script. The November 2026 Claude Cookbook on latency optimization left it out of its final sweep of configurations, because the tasks of its insurance desk agent took only a few calls with small results.